Does LinkedIn conversion tracking count the same things that the business counts? Answering that means confirming the setup of the Insight Tag and the Conversions API, and verifying that every conversion is enabled, has a type and a value, and is attached to the right campaigns. In the Claude marketplace plugin LinkedIn Ads Skills by PaidSync.ai, the listing gives this job to the skill `linkedin-conversion-tracking-check`.